Over months, data engineers at a retailer have piled up broad permissions that let whole families of terminal commands run unasked. Their administrator, Hana, wants those commands reviewed when Claude is making approval decisions itself, and she had planned to ask everyone to prune their permissions by hand.

Claude Desktop on 3P (third-party mode) offers a switch for this inside `autoModeRules`, the object key available since version 6.28899.2. Auto mode is the mode in which Claude decides which actions need approval, using a check on risky actions. The boolean `classifyAllShell` suspends, in Auto mode, the permission rules that allow Bash or PowerShell commands, so more of Claude's commands wait for that check. Hana sets the value of `autoModeRules` to:

```json
{
  "classifyAllShell": true
}
```

Because a model applies Auto mode's rules, a tool that must be blocked for certain belongs in `disabledBuiltinTools`.